The `@` character followed by a path references a file or directory inside a Claude Code prompt. Either kind of path works. For example, this prompt refers to a project's `CLAUDE.md` file:

```
Summarize the conventions in @CLAUDE.md
```

Replace the path with whichever file or folder the request is about. Shortcuts vary slightly depending on the terminal or IDE, and pressing `?` during a session shows the exact list for your environment.